"Claude by Anthropic" is the store listing name for both of Claude's mobile apps. On the App Store, that title identifies Claude for iOS. On Google Play, the identical title identifies Claude for Android. The product names Claude for iOS and Claude for Android therefore refer to apps that appear in their respective stores under this one shared listing name.